Nadia maintains a gift-suggestion tool for a hobby store. When a shopper's whole question is used as the search, the results are sensible but look much alike. She has started typing extra search terms by hand to widen them.

The Claude Cookbook recipe "Retrieval-augmented generation using Pinecone" (February 18, 2024, Python, written for the older claude-2.1 model) automates that step. Claude reads the user's question and generates search keywords from it. This allows a wide, diverse search over the Pinecone index and yields more relevant product descriptions. Each keyword is embedded with Voyage AI and searched separately:

```python
results_list = []
for keyword in keywords_list:
    query_embed = vo.embed([keyword], model="voyage-2", input_type="query")
    search_results = index.query(vector=query_embed.embeddings, top_k=3, include_metadata=True)
    for search_result in search_results.matches:
        results_list.append(search_result["metadata"]["description"])
```

The recipe's prompt asks for five keywords, and the top three descriptions for each are collected.